The founder of a three-person design studio suspects that some prospective clients have stopped replying, and she cannot tell whether upcoming work will meet her monthly goal.

The Pipeline section in the output template of the business-pulse skill, part of Anthropic's Small Business plugin, reports on this with four figures:

- **Weighted pipeline**, with its week-over-week change.
- **Coverage vs. target**, written as a multiple of the monthly target and marked green, yellow or red.
- **Closed-won this week**, as an amount across a number of deals.
- **New deals created**, as a count with a total amount.

Her worry about silent prospects belongs under "Deals needing attention." Each flagged deal appears with its name, its stage and the reason: gone cold, slipped or stalled. If no deal qualifies, the report states "No deals flagged this week."